A solar installer's quoting tool models roof shading in the background. After dropping an unusable Claude response, it must fit a new result into a `user` message that already holds one for that call, and a message allows one result per call.

For async tool calls on the Claude API, the existing block decides the handling.

If it's a progress update (a later `running` result with partial output), replace it with one block holding both outputs and the new result's `status`, running or final. Otherwise the update's output is lost. A phrase like "so far" can stay, since the API tells Claude a late result's `status`.

If it's the call's first running result and the new result is final, replace it with the final result alone. Keep what identifies the work, such as the job ID.